Lena wrote a job that fetches a remote Claude session's transcript as soon as she learns its identifier. Some fetches come back "not found", and her code logs each of them as a deleted session. Later she discovers that several of those sessions exist after all.

On the Compliance API endpoint for retrieving remote session messages, a 404 covers three different cases: the session is still `pending`, the session was deleted, or the session lies outside the organizations her API key may read. The status code alone does not tell her which one applies, so "deleted" is too strong a label; a session she requests very early may simply be pending.

A badly formed identifier is reported differently. If the `claude_remote_session_id` path value (normally `cse_...`) is malformed, the endpoint returns 400, not 404.